A backend engineer at a booking site wants to see how a sample shopping agent handles dates: whether full hotels get filtered out, and what a dated result carries.

The place to read is `api/mock_travel.py` in the travel example of Anthropic's anthropics/commerce-agents repository. It defines `MockTravel`, the example's `StorefrontBackend` over the fixture files. A `travel_date` filter is enforced as availability. A dated result comes back as a quote with up to three extra pieces:

- `free_cancellation_until`, present if the result is refundable
- `date_flex`, a rate strip
- `units_left_for_dates`, present when three or fewer rooms remain

Booking is tied to planning as well. The first `add_to_cart` for a stay books the nights planned in the itinerary, which the example represents as a `TripPlan`. An engineer tracing why a cart holds several nights after one add will find the reason there.